Approval comes before action when this paid media plugin changes an ad account from inside Claude: a change is first put forward as a proposal, and it takes effect only once the user has approved it. The actions on offer include launching and editing campaigns on Meta and Google, shifting budget and cutting wasted spend. This is how the Claude marketplace listing for GoMarble describes the plugin.